**I assumed I'd need to tell the fill script whether my fields.json is in pixels or PDF coordinates. Which flag does that in Anthropic's pdf skill?**

The documented command has no such flag. In the pdf skill of the anthropics/skills repository, a form without fillable fields is filled like this:

```
python scripts/fill_pdf_form_with_annotations.py <input.pdf> fields.json <output.pdf>
```

According to the skill's FORMS.md, the script auto-detects the coordinate system and handles the conversion. The signal lives in fields.json itself: `pdf_width` and `pdf_height` indicate PDF coordinates, while `image_width` and `image_height` indicate image coordinates. One caution applies to the Hybrid Approach, which mixes extracted and visually estimated fields: there, everything must already be converted to PDF coordinates in fields.json.